`status: "running"` on a `tool_result` block in the Claude API's beta Messages endpoint (POST `/v1/messages`) keeps the tool call open, so later `user` messages can send more results for it. It works only for a call to a custom tool that the request defines, and only when the model made that call directly, not from code execution. The request must then declare the `wait_20261101` tool. `status` cannot be sent together with `is_error`.

```json
{
  "type": "tool_result",
  "tool_use_id": "call_03",
  "status": "running",
  "content": "Build started"
}
```